An adverse event graded as severe is not automatically a serious adverse event. Severity describes a grade, for instance an event that interrupts a participant's usual daily activity, whereas seriousness has its own definition based on outcomes such as death or inpatient hospitalization. The reminder that "severe" does not necessarily equate to "serious" appears in the example severity text of the NIH/FDA clinical trial protocol template used by the clinical-trial-protocol skill in Anthropic's anthropics/healthcare GitHub repository.